`{service}-mcp-server` is the naming pattern that Anthropic's mcp-builder guide, written for v1 of the TypeScript SDK, requires for Node/TypeScript MCP (Model Context Protocol) servers. The name is lowercase with hyphens, as in `github-mcp-server`, `jira-mcp-server` and `stripe-mcp-server`. It should be general rather than tied to specific features, descriptive of the service or API being integrated, easy to infer from the task description, and free of version numbers or dates.